**`Session isn't responding`**

Claude Code shows `Session isn't responding` when a background session has stopped responding. A related prompt, `Press enter again to restart this session — it isn't responding`, describes the same condition and includes the way out. Pressing Enter again restarts the session. Claude Code groups both wordings with its background session errors.